Freshly installed, a news publisher's self-hosted Claude Managed Agents server turns away every repository that a developer attaches to a session. The developer then lists `example.com`, expecting it to include `code.example.com`, and nothing improves.

Both results follow from `git.allowed_hostnames` (environment variable `CMA_GIT__ALLOWED_HOSTNAMES`), which names the Git hosts that a session's repositories can be on. It has no default, and a server without it accepts no repositories at all. Matching is exact: wildcards don't work, and an entry doesn't extend to its subdomains. The publisher must list `code.example.com` itself.

Ports matter too. A bare hostname allows port 443, while an entry such as `git.example.com:8443` allows only the port that it names. After editing `compose.config.yaml` on Docker Compose, the developer restarts the server and checks that it shows `healthy`:

```bash
docker compose restart cma-server
docker compose ps cma-server
```